An on-call operations engineer will be watching a long-running coding agent over a test weekend. He wants to know where its output goes and whether anything will warn him if the container runs hot. If the agent was deployed with the AWS CDK stack from anthropics/riv2025-long-horizon-coding-agent-demo (the archived demo from AWS re:Invent 2025), three monitoring pieces come with it, according to the infrastructure README.

Container logs land in a CloudWatch log group whose retention is configurable; the `logRetentionDays` option controls it and defaults to `7`. CloudWatch alarms cover CPU utilization and memory utilization. Container Insights supplies detailed ECS metrics for closer inspection. To keep logs for a different period, he passes the option at deploy time, as the README's cost-optimized example does:

```bash
cdk deploy -c logRetentionDays=3
```